**Q: I'm new to this and want to monitor my site in AI search over time with Atlan's plugin. I don't have to hook up Search Console or GA4 data to get started, right?**

Right, Search Console or GA4 data is optional. In Atlan's "AEO Skills: AI Visibility Audit and Reports" plugin for Claude (AEO is answer engine optimization), the `ai-visibility-setup` skill sets up AI visibility tracking. The setup covers four things: a watchlist of pages and questions, optional Search Console or GA4 data, reminders, and a schedule. Atlan's listing says the skill is for situations such as a user wanting to monitor AI search or add search data.